Theming Claude Code in the Claude desktop app starts with a request to Claude. The user opens a local session in the Code tab and asks Claude to make a mod. Anthropic's changelog gives an example of the kind of look to ask for: cream when the app is in light mode and dark brown when it is in dark mode.